Parameters of every tool in a bakery's wholesale-ordering agent are version-controlled, and nobody has touched them for weeks. Still, the Claude API reports `prefix_binding_mismatch` with `pattern=tool_schema_changed` on Claude Fable 5.1 conversations, and the developer suspects a false alarm.

The report comes from the prefix check of preserved thinking, which confirms that nothing before a replayed `thinking` block has changed. This pattern means that an existing tool's definition was edited mid-conversation. The word "schema" is broader than it looks: the API uses the same word for an edit to the description and for an edit to the `input_schema`.

The developer should compare both fields across consecutive requests. In this bakery's case, one description embeds today's delivery cutoff. Freezing each tool's text for the life of the conversation stops the break. A plain tool that was added or removed would show as `tool_set_changed` instead.